SEP-990, the Model Context Protocol (MCP) proposal created on 2025-06-04 about enterprise identity provider policy controls in OAuth flows, is kept as a historical record. Having reached Final status, it shows the design in the form in which it was accepted. Any change made to the protocol after finalization is missing from it. Developers who need authoritative requirements should consult the current MCP specification together with its changelog.